Ines, a biology student, has just written careful instructions telling Claude to tutor her instead of answering for her. She has no idea yet whether they hold up, and she does not want to rebuild them from memory next month.

The AI Fluency for Students course on Claude Academy closes its learning partner exercise with a test for this. A learning partner is Claude or another AI assistant configured as a study buddy. The student tries a real example from current coursework, so Ines brings a genetics problem from this week. She watches whether the AI maintains its tutoring role or slips into just giving answers. If it slips, she adjusts the instructions. Finally, she saves the configuration instructions as a conversation guide for future use.